# Who decides what for Claude on Amazon Bedrock

Amazon Bedrock is a partner-operated platform for Claude models, so some questions go to AWS and others to Anthropic.

**General access starts in the AWS Console.** A customer requests Anthropic models under Bedrock > Model Access. The models on offer are not the same in every AWS region.

**The Claude Mythos models depend on Anthropic's verification.** Claude Mythos 5.2 (`anthropic.claude-mythos-5-2`) and Claude Mythos 5.1 (`anthropic.claude-mythos-5-1`) have limited availability. An organization must be verified through one of Anthropic's verification programs, of which the Cyber Verification Program is an example.

**Zero data retention for Claude Opus 5.6 can be confirmed by either company.** Claude Opus 5.6 is a Covered Model, a category that requires 30-day retention unless the customer qualifies for zero data retention. Without confirmation from Anthropic or AWS, it operates only in a mode that stores prompts and responses, such as `aws_review`.

**Routing prefixes come from AWS.** A prefix such as `us` or `eu` begins the inference profile ID used to call a model on the `bedrock-runtime` endpoint. AWS introduces more of them as a model ages, which is why its Anthropic model cards and Anthropic's own table can disagree.

**Lifecycle dates belong to the partner.** Anthropic's model deprecations page defines the terms Deprecated and Retired, but the dates on Bedrock are the partner's to set and may not match the Claude API schedule. To learn when a model such as the deprecated Claude Opus 4.5 retires on Bedrock, read Amazon Bedrock's model lifecycle page.